**Same thinking config works on one Claude model and fails on our fallback**

*Primary model is fine. The fallback model returns the line below. Missing a beta?*

```text
adaptive thinking is not supported on this model
```

The cause is the model. Your fallback has only extended thinking, which is deprecated, so a Claude API request for adaptive thinking gets a 400 `invalid_request_error`. Adaptive thinking is the mode in which Claude skips thinking on requests that it can answer directly.

The lasting fix is to move the fallback to a model that has adaptive thinking. Until you do, send extended thinking settings to that model. To check a candidate replacement, read `capabilities.thinking.types` from the Models API.